A sales operations specialist at a solar installer wants new leads added automatically to the calling lists behind her team's Zoom Contact Center campaigns. Her developer already requested permission to create lists and wonders whether that also covers adding people to them.

It does not, according to the granular scopes reference in the partner-built Zoom plugin in Anthropic's knowledge-work-plugins repository. The file maps endpoints to OAuth scopes (permission strings) and treats lists and contacts as two resources. Campaign contact lists use `outbound_campaign_contactlist`: read to get or list, write to create, update to update, delete to remove. The individual contacts on a list use `outbound_campaign_contacts`, with the same four actions.

Creating a list needs `contact_center:write:outbound_campaign_contactlist:admin`, while creating a contact on it needs:

```
contact_center:write:outbound_campaign_contacts:admin
```

The developer adds that second scope.